**Tired of re-exporting everything each week**

*Our script fetches the Claude Enterprise user list, then downloads every person's chats from scratch through the Compliance API. Is there a way to fetch only what's different since last time?*

Yes, and it removes the user lookup too. Call List chats organization-wide, leaving off `user_ids[]`, with `order_by=updated_at`. Page to the end and store the final page's `last_id`. On the next run, send that value as `after_id`.

This is the recommended pattern for keeping an export current. Each run returns brand-new chats plus older ones that have since received a message, moved into or out of a project, or been deleted in claude.ai. Other edits, such as renames, aren't guaranteed to appear. Key your processing on chat `id`, since older chats come back.